**Can I rely on message IDs when I re-read the same local session through the Claude Compliance API, or do they shift as old turns expire?**

For retained turns, you can rely on them. Each message from the local session messages endpoint has an `id` prefixed `clsm_`, and it stays stable for as long as that message's turn is retained. When older turns age out of the organization's retention period, the IDs of the turns that remain do not change.

The `retention_elapsed` placeholder, the single `content_unavailable` message that stands in for turns past the retention boundary, behaves differently. Its ID is distinct from every retained turn's ID, and it changes only when further turns age out.